**Q: Does any Claude plugin include troubleshooting help for Zoom's CoBrowse SDK?**

Yes. The Zoom plugin, a partner-built Claude plugin in the anthropics/knowledge-work-plugins GitHub repository, has a cobrowse-sdk skill with a troubleshooting file titled "Common Issues", located at `partner-built/zoom-plugin/skills/cobrowse-sdk/troubleshooting/common-issues.md`. The file opens with a short list of quick diagnostics for Zoom CoBrowse SDK issues. After that, each entry describes a symptom and gives a fix. The entries cover stale or 404 documentation links, confusion about who creates the session, two conflicting PIN values, agent desk error `30308`, and breakage when quickstarts are adapted to plain HTML or Express.